Secrets, API keys and tokens can end up in .env files that are committed along with a project. One plugin in the Claude marketplace states that its purpose is to keep such values out of committed .env files, and its method is to import and mount them as 1Password Developer Environments. That plugin is called 1Password Developer Tools, and its listing is found at claude.com/marketplace/plugins/1password.